**`sslBackend schannel` and `schannelCheckRevoke best-effort`**

These two git settings work around `CRYPT_E_NO_REVOCATION_CHECK (0x80092012)`, the Windows error raised when git can't check certificate revocation while Claude Desktop on 3P clones a git plugin marketplace. Run both commands on each device, in a terminal opened as an administrator:

```powershell
git config --system http.https://github.com/.sslBackend schannel
git config --system http.https://github.com/.schannelCheckRevoke best-effort
```

Git then clones from that server instead of stopping at the error. It still refuses a certificate that Windows finds revoked, and its connections to other servers don't change. A `"source": "git"` entry needs its own host's address in place of `https://github.com/`.